**Choose the surface first**

Three surfaces, claude.ai, the Claude API and Claude Code, each install skills in a different way. The first takes a zip upload, the second an upload through the Skills API, and the third a folder placed in `~/.claude/skills/` or `.claude/skills/`. Choosing which of the three you build on is where Anthropic suggests a newcomer begin with Agent Skills, its format for packaging expertise in folders around a SKILL.md file.